With a server address and an access token in hand, a developer at a freight-forwarding startup looks for two places to paste them: one for the tool server's URL and one for stored secrets. The agent runs on Claude Managed Agents on Amazon Bedrock (beta), and the usual spots are missing.

On Amazon Bedrock, an MCP server (the source of an agent's MCP tools) is an Amazon Bedrock AgentCore Gateway. The agent names it by its Amazon Resource Name (ARN) instead of by URL. The token belongs with the gateway, which holds its tools' credentials. Credential vaults are not available on Amazon Bedrock.

The gateway also sets the tool names, so any code that matches on a tool's name should use the names that the gateway gives. Access to the tools is controlled by the session's IAM role and the gateway's own authorization.